# How to Gather User Input When Building a Claude Code Plugin Skill

These steps follow the skill-development skill from the plugin-dev plugin in anthropics/claude-plugins-official. A skill is a package of instructions (a SKILL.md file) and optional resources that extends what Claude can do.

1. **Decide whether to collect examples.** Step 1 of the Skill Creation Process is skipped only when usage patterns are already clearly understood. Even an existing skill benefits from it.
2. **Get concrete examples.** Take them straight from the user, or generate them and validate them with user feedback.
3. **Ask focused questions.** Cover what functionality the skill should support and how it would be used. For an image-editor skill, one suggested question is "What functionality should the image-editor skill support? Editing, rotating, anything else?" Another is "What would a user say that should trigger this skill?"
4. **Pace the conversation.** Too many questions in a single message can overwhelm users. Open with the most important ones and follow up as needed.
5. **Stop when the scope is clear.** The step concludes once there is a clear sense of the functionality to support.
6. **Write trigger phrases into the description.** The frontmatter description uses the third person and exact phrases users would say:

```yaml
---
name: Skill Name
description: This skill should be used when the user asks to "specific phrase 1", "specific phrase 2", "specific phrase 3". Include exact phrases users would say that should trigger this skill. Be concrete and specific.
version: 0.1.0
---
```

7. **Return to the user for materials if needed.** Implementation starts with the `scripts/`, `references/` and `assets/` files, which may require user input, such as brand assets or templates for a `brand-guidelines` skill. Create only the directories that are needed, and delete unneeded example files and directories.